Does an Active status mean that a model is the newest of its family? Not for Anthropic's Mythos models. A verified organization can still call Claude Mythos 5.1, which will be retired no sooner than September 1, 2027, yet it is not the current Mythos model. Anyone preparing an upgrade can consult the migration guide, which lists the changes between the 5.1 version and its successor. That successor, and the current Mythos model, is Claude Mythos 5.2.